**Agent view in Claude Code only lists the sessions that are still working, right? Finished ones drop off?**

No, finished sessions are included. Agent view, the session overview screen in the Claude Code CLI, gives you one list of every session you have. That covers three states: sessions that are running, sessions that are waiting on you, and sessions that are done. So a session that has completed its work and a session that has stopped to ask a question both appear in the same list as the active ones. Anthropic announced agent view on May 11, 2026 as a research preview.